**Opus 5 works with ZDR, so Opus 5.6 does too, right?**

Not by default. Claude Opus 5 is compatible with Zero Data Retention (ZDR), but Claude Opus 5.6 requires 30-day data retention by default, so the two models can't be treated as interchangeable on this point. An exception exists for eligible enterprises, which can use Claude Opus 5.6 with ZDR in two situations: for their own internal use, and for products whose users can't prompt Claude. A product in which users do send prompts to Claude isn't among those two cases. The Claude Help Center article "Covered Models" has more detail.